**REQUIRED versus ADVISABLE in the policy-monitor skill**

The `policy-monitor` skill in the ai-governance-legal plugin (repository anthropics/claude-for-legal) compares a company's AI policy with what the company has actually approved. Each gap it finds in a sweep is sorted into one of two classes.

| | REQUIRED update | ADVISABLE update |
|---|---|---|
| Trigger | An output contradicts a policy commitment, or an approved use case has no policy coverage and affects external parties | The policy is silent but not in conflict |
| If nothing changes | A material misrepresentation results | The practice is defensible, though cleaner with an update |
| Timing in the report's next steps | Decisions are needed before the use cases go live, or immediately if they are already live | Lower urgency, addressed at the next policy refresh |

The lower class still carries weight. The skill calls an ADVISABLE update important when the practice affects external parties or creates a reasonable expectation.

Each class comes with an illustrative case built on an AI Impact Assessment (AIA), the document that approves an AI use case.

In the REQUIRED case, the policy states "we do not use AI in employment decisions," and an AIA has approved an AI-assisted tool for screening job candidates, with human review required. The human reviewer does not save the statement. AI now takes part in employment decisions, so the claim of not using AI has become inaccurate.

In the ADVISABLE case, the policy states "we use AI to improve our products and services," and an AIA has approved an AI feature that produces customer support drafts. The wording technically covers the feature but is vague. More specific language is advised so that customers know what they are interacting with.